Create, schedule the release, iterate: Go code follows those steps to let the SDK run custom tools for a Claude Managed Agents session. Iteration is a `range` over `runner.All()`, and the release is `defer runner.Close()`. Creation needs three values, namely a context (`runCtx` below), the ID of the session, and the options struct that holds your tools.

```go
opts := anthropic.SessionToolRunnerOptions{Tools: []anthropic.BetaTool{runTests}}
runner := client.Beta.Sessions.Events.NewToolRunner(runCtx, session.ID, opts)
defer runner.Close()
```

The call that takes those three arguments and returns the session tool runner is `NewToolRunner`.